**Slow approvals and forged replies: why does the delay matter?**

*My support agent on Claude Platform asks a manager to sign off on refunds through an async tool. A colleague says the waiting period is the dangerous part. How so?*

Your colleague is right. An async tool's result can show up much later in the conversation than the call that requested it. That gap raises the chance that someone uses prompt injection, meaning planted text that tries to steer Claude, to pass fake text off as the tool's result.

In your setup, the agent is waiting on the manager when a customer's email, written to read like the sign-off, arrives in a different tool's output. If Claude takes it as real and nothing else checks, the money is paid out.